**The `$packageManagers` entry**

`$packageManagers` is a host value for `allowedEgressHosts`, the egress allowlist of Claude Desktop on third-party (3P), in version 20.3155.0 or later. It stands for GitHub and the sites of common package managers, such as npm and PyPI:

```json
{ "host": "$packageManagers", "surfaces": ["claude", "code"] }
```

Because `github.com` is part of the set, a shell command that the agent runs can send data to GitHub with any account's credentials. The complete host list appears in the **Egress** section of the in-app configuration window once you have added the entry there.